# Giving Outlook users Claude when they have no Claude accounts

Some organizations route API traffic through Microsoft Foundry, Google Cloud Vertex AI, Amazon Bedrock, or an LLM gateway of their own. Their staff need no Claude account to get Claude in their mail and calendar, because the Outlook add-in can connect over that same route. Teams that have set up a gateway for Claude Code will recognize the pattern, since it is identical. The product is Claude for Outlook, and its third-party connection is generally available, limited to Claude Sonnet 5 or later and Claude Opus 4.7 or later.